**Do I have to remember each skill's name and call it every time? I assumed Claude Cowork only uses a skill if I type its name.**

No, naming it is optional. A skill in Claude Cowork (a folder of files that teaches Claude how you want a certain kind of work done) gets picked up automatically: Claude notices that your task matches a skill you have installed and loads it at the point it's needed. The skill does have to be installed for this to happen. If you prefer to be explicit, you can ask for it directly, for example by writing "use the board memo drafting skill." Both routes are valid.